**Telling whether a Plugin's scan is running, finished or failed to run**

After an administrator in a Claude Enterprise organization uploads a Plugin with `POST /v1/organizations/plugins`, the response shows where the content scan of the served version stands. A scan still underway is marked `processing`. One that ran all the way through is marked `completed`, and one that was unable to run is marked `errored`. These values live in the `status` field of the Plugin object's `content_scan`. The Plugins API is unavailable to Claude Console organizations and to those with HIPAA readiness enabled.